A 7-day moving average of revenue covers the current row and the six rows before it, which gives `AVG(revenue) OVER (ORDER BY date_col ROWS BETWEEN 6 PRECEDING AND CURRENT ROW)`. Accumulating revenue from the first row onward needs no lower limit, so a running total is `SUM(revenue) OVER (ORDER BY date_col ROWS BETWEEN UNBOUNDED PRECEDING AND CURRENT ROW)`. Aliased `moving_avg_7d` and `running_total`, these expressions are among the window function patterns of `sql-queries`, a skill in Anthropic's data plugin in the knowledge-work-plugins GitHub repository.